**Briefing: Fiona Fung's Code with Claude session on running an AI-native engineering organization**

Fiona Fung, Director of Engineering for Claude Code, gave a Code with Claude session on running an AI-native engineering organization. The session was recorded, and its page on claude.com offers the recording to watch.

*The argument.* The session's description concerns a particular transition: the point at which agentic coding, meaning coding work carried out with AI agents, stops being a tool that individuals use and becomes the default across a whole organization. At that point, the description argues, the difficulty moves away from the software. In its words, "the tool isn't the hard part...your processes are."

*The example.* Fung drew on Anthropic's own experience. She walked through what broke at the company, and the description names three areas:

- review
- ownership
- hiring

*The response.* The session also covered the norms that Anthropic had to rewrite in order to keep shipping. It therefore has two halves that fit the argument: an account of the processes that failed at Anthropic, and an account of the working norms that the company changed.

The session page is at https://claude.com/code-with-claude/session/sf-running-an-ai-native-engineering-org.